**How to add an entry to claude-code-playground (Anthropic staff)**

An entry is a folder holding one setup, skill or demo in claude-code-playground, the collection that the Anthropic DevRel team publishes on GitHub as anthropics/claude-code-playground. Only Anthropic staff add new entries, and the work happens in the private source repository, not in the public one. CONTRIBUTING.md lays out four steps.

1. **Start from the template.** Copy `_template/README.md` into a new folder. The directory map in the root README shows which directory the folder belongs under.
2. **Complete the checklist.** Work through every item in `_template/PREFLIGHT.md`. When any item is not a clear yes, stop and ask before opening a pull request.
3. **Scan locally.** Run the private repository's pre-flight scan on your own machine. CI (continuous integration) in that repository runs the same scan on every pull request, along with a secret scan.
4. **Open the pull request.** Use the pull request template.

While building the folder, keep the entry self-contained. Its dependencies, its instructions and its licensing notes all go inside the entry's own folder. Nothing of that kind is placed at the top level: an entry adds no dependencies, package manifests or tooling at the repository root.